`/ip-legal:portfolio --add` is Mode 3 of the portfolio skill in the ip-legal plugin of Anthropic's claude-for-legal repository. It adds one asset interactively by asking for ten items:

1. Type (trademark, patent, copyright, design or domain)
2. Jurisdiction
3. Mark, title or invention name
4. Record owner
5. Key dates (filing, registration, grant, priority, expiration)
6. Numbers
7. Classes or claims count
8. Whether the IP management system tracks it under a docket ID
9. Outside counsel or foreign associate, if any
10. Business owner